# Troubleshooting the MongoDB Atlas fraud-review agent on Claude Managed Agents

These entries cover the Claude Cookbook fraud-review notebook (published June 22, 2026), which uses the Python SDK's `client.beta` calls.

**The run has stopped and is waiting for input.** The notebook's `run_gate_loop` function answers data-tool calls by itself, but an `escalate` call pauses for a human. Without `AUTO_APPROVE`, the reviewer is prompted inline to type approve or reject. For unattended runs such as CI, set `AUTO_APPROVE` so that the gate resolves deterministically.

**With `AUTO_APPROVE`, one verdict contradicts the agent.** This is intended. The automatic gate overrides the agent on the seeded structuring case, `txn-review-struct`, so that a differing human verdict is visible in the output.

**A human decided the case, yet the record shows `reviewed_by` as "agent".** The host handler derives that field from one input:

```python
reviewed_by="human" if inp.get("escalated") else "agent"
```

After an escalation, the system prompt tells the agent to call `record_decision` with the human's decision, `escalated=true`, and `recommended_decision` holding its own earlier recommendation. A call that omits `escalated` is stored as an agent review.

**You want to see what the session is doing.** Open `https://platform.claude.com/workspaces/default/sessions/{session.id}` in the Console, substituting the id of your session. The id printed in the cookbook begins with `sesn_`.

**You are unsure what `sessions.create` expects.** The cookbook passes the agent as an object with a type, an id and a version, and the environment as a plain id:

```python
session = client.beta.sessions.create(
    agent={"type": "agent", "id": agent.id, "version": agent.version},
    environment_id=environment.id,
    title="Fraud review",
)
```